**Limiting which services a managed machine uses to reach Claude**

An administrator who controls Claude Code logins faces two separate questions. One is which account a session uses when talking to Anthropic, and `forceLoginMethod` and `forceLoginOrgUUID` answer it. The other is which service carries the requests in the first place: the Anthropic API, Amazon Bedrock, an LLM gateway, or another provider. To restrict that choice on a managed machine, list the permitted services in managed settings under `allowedProviders`. Machines need Claude Code v2.1.285 or later for this setting.